Forecast Accuracy and MAPE (Mean Absolute Percentage Error) are two measures defined in the variance-analysis skill of Anthropic's finance plugin, from the knowledge-work-plugins repository. The skill recommends tracking how accurate forecasts are over time, period by period, in order to improve planning. Its definitions are:

```
Forecast Accuracy = 1 - |Actual - Forecast| / |Actual|

MAPE (Mean Absolute Percentage Error) = Average of |Actual - Forecast| / |Actual| across periods
```